**Where does Claude for Word get a document's label, and what if I label it mid-session?**

*I applied a blocked Purview label while chatting with Claude in the side pane. When does it notice? And does it look at files I attach?*

With sensitivity label blocking on an Enterprise plan, Claude for Excel, PowerPoint, and Word reads the Microsoft Purview sensitivity label from the document on your device. The check covers the document you have open, plus attachments that are PDF files or in current Office formats. A label that you apply while the task pane is open takes effect once you return to the pane or reload it.